**Before and after: AI agents at Jane Street**

Anthropic's case study of the global trading firm Jane Street contrasts the firm's earlier experience with AI agents and its later results with Claude. Four comparisons stand out.

| Area | Earlier or usual situation | Later situation |
|---|---|---|
| Autonomous research | Developers struggled for years to build agents that could finish research tasks on their own across large datasets, and early attempts were frustrating and inconsistent. | Researchers supervise teams of agents that analyze code, monitor training runs and process results. |
| Experiments | Experiments needed constant supervision. | Experiments run on their own over a weekend. |
| Codebase migration | Similar work would normally have taken a team months. | One researcher used Claude Fable to refactor his large Python application into a clean structure, then migrated it to a more robust language in about a week. |
| Internal evaluations | Models once passed just 1% of the tests. | Models outgrew the tests, so the firm built a harder agentic coding evaluation. |

The last row refers to tests that Jane Street runs internally. They take work already completed by the firm's own engineers as the standard and grade an agent's work against it for quality, accuracy and trustworthiness.